**Matching a brand skill to the tokens that ship**

Teams that keep a design-tokens package may want their /on-brand skill, a reusable command created in Claude Cowork to enforce brand rules, to reflect what actually ships. Claude can achieve this by reading the tokens package directly. The way to grant that access is to add the GitHub connector, which is marked optional in this setup and is not required to create the skill.